**Decision guide: what replaces a forced tool call on newer Claude models**

Forced tool use in the Claude API means setting `tool_choice` to `{"type": "any"}` or `{"type": "tool", "name": "..."}`. Models such as Claude Sonnet 5.6, Claude Opus 5.5 and Claude Fable 5.1 reject both values with a 400. The right substitute depends on why the call was forced.

**Was the tool only a way to get JSON back?** Use structured outputs, configured through `output_config.format`. The tool was a container for data, and structured outputs take over that job.

**Does Claude need to run a real tool?** Set `tool_choice` to `{"type": "auto"}` and state the expectation in words, such as "Use the get_weather tool to answer". A call is not guaranteed under `auto`, so your code must detect a missing call and retry.

**Were you relying on well-formed arguments?** Set `strict: true` on the tool. With `auto`, the arguments then conform to the schema when the response's `stop_reason` is `tool_use`. The pairing of `any` with `strict: true` is reserved for models that support forced tool use.

**Did you need exactly one call?** On these models no `tool_choice` setting gives that, because it came from combining `disable_parallel_tool_use` with `any` or `tool`. The upper bound survives: `{"type": "auto", "disable_parallel_tool_use": true}` permits one call at most. Without the flag, Claude may request several tool calls in one response. The lower bound becomes your code's responsibility, through the check and retry described above.

**Should Claude avoid tools altogether?** Send `{"type": "none"}`, which these models accept.